**Support contacts on the Claude Enterprise plan**

An organization on the Claude Enterprise plan can receive two kinds of help from Anthropic: human support, where a member opens a ticket with Anthropic's support team, and AI support, which can answer many common questions instantly. The Support contacts setting determines which members get which kind. A support contact is a member who is allowed to open tickets with Anthropic's human support team. Any user who hasn't been configured as a support contact is helped by AI support instead.

The setting belongs to the Enterprise plan, and two roles can configure it: Primary Owners and Owners.

Routing works through groups. While the feature is turned on, the organization designates one or more groups, and the members of those groups can reach a person at Anthropic. The rest of the organization gets AI support, which handles most questions instantly.

Support contacts are easy to confuse with another setting, the internal help contact. The two point in different directions. Support contacts govern access outward, to Anthropic's human support team. The internal help contact setting points inward: it tells members whom inside their own organization to contact when they need help with Claude. An Owner who wants employees to know which colleague to ask about Claude needs the internal help contact setting, while an Owner who wants to choose who may open a ticket with Anthropic's staff needs Support contacts.